**Q: If my accounting connection is down when the pulse runs, I believe the report carries on without the cash numbers instead of trying again. Have I got that correct?**

Yes. The business-pulse skill in Anthropic's Small Business plugin has a rule for this case. When the cash read from the connected ledger (the accounting system, such as QuickBooks or Xero) returns an error, an empty response or a "not connected" state, Claude is told to mark the entire Cash section as "n/a — ledger unavailable" and to name which ledger failed. It then continues with the rest of the pulse. The instruction is explicit that the call should not be retried.